`computer_toolset_20260801` is the computer use toolset to declare for Claude Fable 5.2 and Claude Mythos 5.2. It takes over from the earlier `computer_20251124` tool, for which both models return a 400 error on all platforms other than Amazon Bedrock. Claude Opus 5 accepts the earlier tool when its beta header is sent, so code migrating from that model may still declare it. Changing the declaration is half of the work: the agent loop must also be updated for the toolset.